# Omitting or reordering thinking blocks causes a 400

A history once held three thinking blocks from `claude-fable-5-2`, and the application now sends back only the first and third. Leaving out the middle block breaks the prefix check, which preserved thinking uses to confirm that what precedes a block is unchanged. Moving a block that sat between others breaks it too, and so does altering anything ahead of a block after Claude produced it. In each case the Claude API can reject the request with a 400 saying ``Invalid `signature` in `thinking` block. The block is bound to a different conversation``, sometimes followed by a description of the change.